**Q: Someone forgot to clock out. I believe payroll-prep can fix the shift in Gusto, but only if I supply the real times. True?**

True. In Anthropic's small-business plugin, the only way the payroll-prep skill ever changes a punch is Gusto's `record_time` tool. It writes only the times you stated, shows them to you first, and saves them as an `update` of the existing shift rather than a second entry. An assumed time is never written. The skill also warns about one trap when the record is re-read: a contractor's confirmed hours come back with blank clock times, and they should not be written again. The parameters the call refuses without, such as timezone, are listed in the plugin's `connector-call-shapes.md` file.